**SKILL.md prose rules in claude-tag-plugins**

In anthropics/claude-tag-plugins, `SKILL.md` is a plugin's connection guide and description of core operations for one SaaS service. The contributing guidelines restrict what its text may claim: specific performance numbers or benchmark claims are not to be included without a citation. The guidelines also ask authors to keep the prose qualitative and to "let the API reference docs carry the detail."